# Admin checklist: activating Defense Access in Claude Console

Use this checklist after your organization is approved for Defense Access in Anthropic's Cyber Verification Program (CVP), the tier for security operations, incident response, malware analysis, detection engineering, and vulnerability triage and validation. In Claude Console, approval has no effect until the program is assigned to a workspace.

- [ ] **Sign in as an organization admin.** The setup in the Console is done from that role.
- [ ] **Choose the workspace.** Create one or reuse one you have. The default workspace isn't an option.
- [ ] **Review membership.** The workspace should contain only people who are meant to get the advanced cyber capabilities.
- [ ] **Find the tier.** Go to the Programs page and select the "Defense Access" card.
- [ ] **Flip the switch.** In the Workspaces table, turn on Access for your workspace.
- [ ] **Clear the row.** Select any cell that shows "Not set," "Not met," or "Allowed," and carry out the fix it presents.
- [ ] **Confirm the count.** The page reports active workspaces in the form "1 of 2 workspaces active." If the first number is lower than you expect, some workspace hasn't met the requirements, and it will stay inactive until it does.
- [ ] **Record the deadline.** Defense Access participants have until February 28, 2027 to meet the updated security requirements. Missing the date turns CVP access off, and it remains off until the requirements are met.

The workspace, switch, row, and count steps are the same for the other two tiers, Red Team Access and Specialized Access, using that tier's card on the Programs page.